**Decision Guide: Choosing an Atlassian MCP Skill**

Atlassian MCP is the Claude marketplace plugin that brings Jira, Confluence and Compass within reach of Claude Code. Among the skills (slash commands for specific jobs) that its listing names are /triage-issue, /search-company-knowledge, /generate-status-report, /spec-to-backlog and /capture-tasks-from-meeting-notes. The questions below match a need to a skill.

**Do you need to find something that your organization has documented?** Choose /search-company-knowledge, which runs queries against internal documentation. It fits with one of the plugin's key capabilities, the searching and summarizing of content across Jira, Compass and Confluence.

**Do issues need sorting?** Pick /triage-issue. That skill categorizes issues and prioritizes them.

**Does a project need an update?** Use /generate-status-report, which handles two steps: it creates the project update and it publishes it.

**Are you starting from a document?** The choice depends on the kind of document. Meeting notes go to /capture-tasks-from-meeting-notes, and a Confluence spec goes to /spec-to-backlog.

**Do you want a new issue or page?** Describe it in a prompt. Creating issues and pages via natural language is another of the key capabilities that the listing states for the plugin.

In brief, /search-company-knowledge is for lookup, /triage-issue is for category and priority, and /generate-status-report is for published project updates.